`output` blocks pass resource IDs from Terraform to the code that starts Claude Managed Agents sessions. They are needed because Anthropic's Terraform provider, in beta, defines resources such as agents and environments but creates no sessions. Either the application starts a session, or a deployment starts one on its schedule. This example assumes an agent resource named `assistant` and an environment resource named `dev`.

```hcl
output "agent_id" { value = anthropic_beta_agent.assistant.id }
output "environment_id" { value = anthropic_beta_environment.dev.id }
```